**Our old Claude Managed Agents config has `speed: "fast"` on Opus 4.8, and now it errors. I thought 4.7 and 4.8 both had fast mode?**

That information is out of date. Fast mode has been removed for Claude Opus 4.7 and Claude Opus 4.8, and setting `speed: "fast"` on either model returns an error. Switching from 4.8 to 4.7 won't help.

Either drop `speed: "fast"` from the model config or move to a model that supports it. In Managed Agents (beta), those are Claude Opus 5.5, on the Claude API and Claude Models on Google Cloud (Anthropic managed), and Claude Opus 5, on the Claude API only. A working Python value for `model` is:

```python
model = {"id": "claude-opus-5-5", "speed": "fast"}
```